A developer at an insurance software vendor wrote a validator that accepts a storage identifier only if it begins with `estrg_`. It worked until a team using Claude Platform on AWS registered an S3 bucket, and the validator rejected the ID that came back.

The returned ID was correct. In the Claude API's External Storage beta (`anthropic-beta: efs-2026-10-01`), where an organization registers a bucket in its own cloud account, an object's `id` normally starts with `estrg_`. There is one exception: through Claude Platform on AWS, storage whose `provider_config.type` is `aws` has its bucket ARN as its ID.

```
estrg_01SDCCSbTxrXDpWc1phhtcfK
arn:<partition>:s3:::<bucket_name>
```

In the second form, `<partition>` is the partition of the bucket's region and `<bucket_name>` is the bucket's name. The validator needs to accept both forms if the code handles S3 storage through Claude Platform on AWS.